An application that assembles conversation history by hand might put a file's content block into the assistant's turn. If the request uses Claude API version `2026-10-21`, inspect those turns when a 400 validation error comes back. That version refuses any request in which an `assistant` message directly holds one particular block type, and resending it unchanged will not help. The type to look for is the `document` block.